Stopping zero data retention (ZDR) for an end customer is a change that the platform makes to that customer's traffic. The platform takes the customer's requests for models covered by its ZDR terms and moves them to 30-day retention. It makes this move when the customer's `programs.efs.status` calls for it, such as a `rejected` result, and whenever Anthropic says to.